A backend developer checks how many Claude tokens flowed through one API key last month. He filters by the key's ID as an identity, and the total looks far too small for such a heavily used key.

He used `actor_ids[]` on the Claude API's beta endpoint `GET /v1/organizations/analytics/usage`. That filter selects usage attributed to specific identities by tagged ID: `user_...`, `svac_...` for a service account, or `apikey_...`. An `apikey_` entry matches only usage attributed to the key itself, not usage on that key attributed to a user or service account. To get every request the key authenticated, he needs `api_key_ids[]`:

```
GET /v1/organizations/analytics/usage?starting_at=2026-03-01T00:00:00Z&api_key_ids[]=apikey_...
```

`actor_ids[]` remains right for questions about a person or service account, with `group_by[]=actor` giving per-identity rows. The endpoint needs a `read:analytics` or Admin API key, and HIPAA-readiness organizations get a 400.